A `/claude-api prompt-audit` finding, when it is used for latency work on the Claude API, is reported in three short pieces: where in the prompt the issue sits, which pattern it matches, and what edit would fix it. The edit has the same standing as any other change in `/claude-api latency-optimize`. It is not called a win until the project's eval shows that quality held and a measurement on this workload shows that the wait fell.